**The Routines page on claude.ai/code**

The Routines page in Claude Code on the web, at claude.ai/code, received a new layout in Claude Code 2.1.271, released September 14, 2026. It was organized into two tabs, Yours and Templates, and showed routines as two-column cards that displayed run status. The calendar view was removed from the page in the same release.